**Quick one: what kinds of credentials does a Managed Agents vault take, and what is each looked up by?**

Three types. A vault is the Claude Managed Agents store for credentials that Anthropic manages on your behalf, and its entries fall into two categories:

| Type | Used for | Keyed by |
|---|---|---|
| `mcp_oauth` | MCP (Model Context Protocol) servers | `mcp_server_url` |
| `static_bearer` | MCP servers | `mcp_server_url` |
| `environment_variable` | Services that read a secret from an environment variable | `secret_name` |

For the two MCP types, the key is the URL of the server that the token belongs to. For `environment_variable`, the key is the name of the variable, and self-hosted sandboxes do not support this type yet.